**Q: New admin here. When people say Claude for M365 sends "diagnostics" to Anthropic, what's actually in there?**

The diagnostics are traces, logs, and metrics. What Claude for M365 sends Anthropic in them includes counts, durations, error types, the Office API call that failed, the model, request IDs, the names of built-in tools, the Office app and its platform, and a session ID.

Traces add the Office version, and when the user signs in with a Claude account, they add the organization ID as well. Metrics carry some app-specific extras, such as Word's Track Changes setting. If your organization has a custom OpenTelemetry collector's settings loaded, traces and logs go only to that collector, while metrics still go to Anthropic.